The Zoom Apps SDK skill (`zoom-apps-sdk`) in the partner-built Zoom plugin of Anthropic's knowledge-work-plugins repository offers a practical decision rule that maps what a developer says to the SDK they need. "I want a sidebar app inside Zoom" leads to the Zoom Apps SDK. "I want to embed Zoom meeting UI inside my product" leads to the Meeting SDK.